Step 4 of Anthropic's single-agent-loop-kit skill tests two failure paths of a subagent tool directly, with no model in the loop. A call with a required field missing must be refused, and a result that does not fit the response schema must come back flagged. Both are kept as unit tests. If the wrapper tool took on a hard limit, such as a required approval or a cap on what the subagent may change, it is also called directly with a case that must be refused, and that becomes a unit test too. Usually no rule moves, since the subagent keeps its prompt and tools.